DNS queries from gVisor pods to the kube-dns ClusterIP get dropped on a kube-dns GKE cluster that runs NodeLocal DNSCache. The cache intercepts traffic at node level, which GKE Sandbox does not support. Self-hosted Claude Managed Agents sandboxes are gVisor pods, so they must use the `kube-dns-upstream` Service instead. Get its address with `kubectl -n kube-system get svc kube-dns-upstream -o jsonpath='{.spec.clusterIP}'`, then record it as `gke.kubeDnsUpstreamIP` and set `gke.dns: nodeLocalCache` in the `cma-sandboxes` Helm chart's settings file.